Open source appears in the descriptions of two partner platforms that receive OpenTelemetry traces of Claude requests. If the goal is observing and evaluating agents on an open-source platform, the match is Langfuse. If the goal is observability built on open source, the match is Elastic. Each accepts OTLP, the OpenTelemetry Protocol, which a platform needs in order to take traces from the Claude API or the Anthropic SDK.